A Claude Approvals rule can borrow shared settings and still adjust part of them. In the rule below, the local `strict` supplies a verdict with `claude: comments`, and the rule changes only `seats`, the number of people required, so `claude: comments` stays:

```yaml
    use: ["@strict"]
    verdict: { seats: 2 }
```

That key-by-key replacement happens within `verdict`, `findings`, and `reuse` when it is a map. Setting `override`, `if`, `paths`, or `advisory` on the rule swaps out the borrowed value entirely. Those seven keys are the ones that `use` copies from a local in `.claude/approvals.yml`.